An old iPhone left in a drawer, or the one a person already carries, can serve as a phone with fewer apps through Tinyphone. Essentials, Dumbphone and iPod are the options, and a different mode is available for a while when needed. In the Tinyphone plugin listed in the Claude marketplace, this topic belongs to the skill named `tinyphone-focus-phone`.